Mapping return codes to colours, an engineer on a film-festival scheduling agent (Claude Fable 5.1) picks green for 0, a harmless yellow for 1 and red for 2. The codes come from `drop_block_probe.py`, the Python script that replays captured requests against the Claude API's preserved-thinking check to see whether earlier `thinking` blocks still match their conversation.

The meanings are 0 for no break, 1 when a conversation was inconclusive, and 2 when at least one conversation broke. These numbers do not form a severity scale, so a CI job should react to any non-zero exit and should not let 1 pass as minor. The companion script `prefix_diff.py`, which compares consecutive requests, uses 1 differently: it exits 1 on any mismatch or chain break. A single rule covers both scripts in his pipeline: anything other than 0 fails the job.